**Is there a rule of thumb for converting Managed Agents API JSON into HCL for Anthropic's provider, or do I look up every field?**

One rule goes a long way: the type value turns into the key. Where the API takes `{"type": "auto"}`, the Terraform provider takes `{ auto = {} }`. Applied to an agent toolset's default permission policy, that gives:

```hcl
default_config = { permission_policy = { auto = {} } }
```

Plan for what that policy does at run time. With `auto`, a tool call can pause until your client approves or denies it, so the client has to handle those decisions.

The rule doesn't replace lookups. The provider is in beta and its shapes can differ from API request bodies, so take the arguments from each resource's Terraform Registry page.